Mei is designing an internal report on her company's Claude Platform use and needs headings for the events she will receive. She asks how Anthropic's audit feed groups them.

As of its announcement on March 30, 2026, the Claude Platform Compliance API tracked two categories of activity.

The first category is admin and system activities. These are actions that modify access to or configuration of resources, such as creating an API key or adding a member to a workspace.

The second category is resource activities. These are user-driven actions that create or modify resource data, such as creating a file or deleting a skill.

Mei can use those two names as her headings. She needs no third heading for conversations with the model, because the Compliance API does not log inference activities.